Computer use, the Claude Platform tool that lets Claude operate a desktop through screenshots and mouse and keyboard actions, has one main drawback, which is speed. It is the slowest of the common tool options. The cause is that Claude typically needs a fresh screenshot once each batch of actions is done. Narrower tools are therefore preferred whenever they cover the use case, and computer use is the one to reach for when nothing else fits.